**Web search versus web fetch: what is each for?**

*The Claude API has one tool called web search and another called web fetch. Aren't those the same thing? And where do I plug in my scraper?*

They do different jobs. The web search tool lets Claude search the web, while the web fetch tool lets it retrieve the content of a page. Your scraper has no part to play in either one. Both are server-side tools, which means they run on Anthropic's infrastructure rather than in your application. After you include the tool definitions, for example `web_search_20260318` and `web_fetch_20260318`, Claude takes care of the queries, the fetching and the processing of results.